Before ending a paid Claude plan, a subscriber needs to recall where the signup happened, because that platform decides which cancellation steps apply. There are three routes: the web or Claude Desktop, Claude for iOS, and Claude for Android. Someone who subscribed in the Android app, for example, follows the Android steps. The request can be made whenever the subscriber chooses, and this holds for the Claude Pro, Max, and Ultra plans.